Before scheduling the work of connecting SPIFFE workloads to the Claude API with Workload Identity Federation, confirm readiness in two systems. In the SPIFFE deployment, identities should already be issued and workloads should be able to get JWT-SVIDs, their signed identity tokens. In the Anthropic organization, the person doing the setup must be allowed to create service accounts, federation issuers and federation rules. That permission applies in the Claude Console.